**Q: What was wrong with Jamf's old self-evaluations, and did the Claude Cowork version actually feel any different to the people doing them?**

Nick Benyo, a software engineer at Jamf, told Anthropic that engineers used to either rush through the self-evaluation or feel overwhelmed and avoid filling it out entirely. The results were inconsistent, and managers had to work with whatever they got. With the Claude Cowork skill, which turns the review spreadsheet into a guided conversation, he said the engineer walks away feeling they had a real conversation rather than awkward self-promotion. Benyo went through it himself, and when the skill reframed something he said about his own work, he almost typed back "I feel so seen right now."